Priya runs the platform team at a logistics company. Her organization sends its telemetry to a destination, and she keeps a spreadsheet of which workspaces belong to it. Teams come and go, the spreadsheet drifts, and she wants a small Go program to keep the membership current instead.

The Anthropic Go SDK (anthropic-sdk-go) covers this with a beta service, `client.Beta.Organization.TelemetryDestinations.Workspaces`. It is nested under the organization's telemetry destinations and has three methods, which match her three chores:

- `List` shows the workspaces of a destination.
- `Add` puts a workspace on a destination.
- `Remove` takes a workspace off a destination.

Priya's program can call `List` to see the current state, compare the result with what she expects, and then call `Add` or `Remove` for each difference. The service lives under `client.Beta` because it is a beta part of the SDK.